**New to this. In a Claude batch, do `model` and `messages` go straight on each array item, like a normal call?**

They go one level deeper. With the TypeScript SDK, every entry in the `requests` array of `client.messages.batches.create()` has two fields, `custom_id` and `params`. The Messages API parameters (`model`, `max_tokens`, `messages`) belong inside `params`. The `custom_id` is a string you pick yourself, and it returns on the matching result as `result.custom_id`, which tells you which request a result belongs to.

```typescript
import Anthropic from "@anthropic-ai/sdk";

const client = new Anthropic();

const messageBatch = await client.messages.batches.create({
  requests: [
    {
      custom_id: "request-1",
      params: {
        model: "claude-opus-5-6",
        max_tokens: 16000,
        messages: [
          { role: "user", content: "Summarize climate change impacts" },
        ],
      },
    },
  ],
});
```